**`cache_control` on computer use and browser use toolsets**

On the Claude API, `cache_control` marks a prompt caching breakpoint. For the computer use and browser use tools, it belongs on the toolset entry itself, and the breakpoint then lands after the toolset's definition. This is the field to add to that entry in the JSON request:

```json
"cache_control": { "type": "ephemeral" }
```

The marker isn't accepted inside a member's `configs` entry, because the members of a toolset load as one definition.